# Reference card: writing "no budget" in each Claude Managed Agents SDK

In Claude Managed Agents (beta, header `managed-agents-2026-04-01`), a session can be created with a budget, which is a cap on the list cost it may consume. To lift that cap entirely, send a session update whose JSON body contains `"budget": null`. Each client spells the null differently:

| Client | How to pass it |
| --- | --- |
| Python | `budget=None` |
| TypeScript | `budget: null` |
| Ruby | `budget: nil` |
| Go | `Budget: param.NullStruct[anthropic.BetaManagedAgentsBudgetLimitParam]()` |
| Java | `.budget(Optional.empty())` |
| C# | `Budget = null` |
| PHP | `requestOptions: ['extraBodyParams' => ['budget' => null]]` |
| CLI | `--budget null` |
| Rust | `.budget(Nullable::Null)` |

**Before you send it.** The change cannot be reversed. The API takes a non-null `budget` only when the session has one at that moment, so once the cap is gone it stays gone for that session. The same rule means that a session started with no budget can never gain one.

**The other option.** Exactly one other kind of budget update exists, which is swapping in a new `max_list_cost` (`maxListCost` in Java and PHP, `MaxListCost` in C# and Go). The amount is in cents, so "500" means $5. You may move the cap up or down, provided that the new figure is strictly above the list cost the session has already consumed. A figure equal to the consumed amount does not qualify.

**What happens next.** If the session paused because it reached its cap, either update restarts the paused work automatically. No separate resume request is needed.